**A silent failure: losing skill instructions mid-conversation**

An agent can get worse partway through a session with no error message if the instructions of an activated Agent Skill are dropped from its context. The model carries on, now lacking the skill's specialized guidance. The risk exists in agents that truncate or summarize older messages once the context window is full. Since skill instructions are durable behavioral guidance, those agents should leave them out of pruning. This practice is known as protecting skill content from context compaction.